**What the sector command tells Claude to produce**

The sector command, a slash command in the equity-research plugin of Anthropic's repository anthropics/financial-services, directs Claude to load a skill named `sector-overview` and then write an industry landscape report. The report is to cover three subjects: market sizing, competitive dynamics and investment implications. The instruction in `commands/sector.md` reads:

```
Load the `sector-overview` skill and create an industry landscape report covering market sizing, competitive dynamics, and investment implications.
```

The repository's README states that nothing in it constitutes investment advice and that its agents draft analyst work product for review by a qualified professional.